**What kind of work is Claude Cowork supposed to be good at, and how does Anthropic suggest a team begin?**

Anthropic's guide "Deploying Claude across your organization" says that every business function has work that is high-volume, information-dense and process-driven, and that this is exactly the shape of work that office agents like Claude Cowork handle well. On how to begin, the guide suggests three steps in order: start with a pilot, evaluate the results of that pilot, and then scale from there. The pilot comes first so that any expansion rests on results a team has actually evaluated.